**A failed download and a missing control, one possible cause**

If the Enterprise Frontier Safeguards (EFS) eligibility list won't download and the Claude Console also lacks **EFS eligible**, check what the two have in common: whether your organization accepted the EFS terms. The Console control has a further requirement, the Organization Admin role, while the download also needs approval to offer EFS. With role and terms both confirmed, a control that stays missing is a question for the Anthropic account team.